**Strengths, weaknesses and reasoning in a model grader prompt**

The "strengths", "weaknesses" and "reasoning" fields in a model grader prompt are there to accompany the "score". A model grader is an AI model asked to assess another output during prompt evaluation. Claude Academy's Claude with Amazon Bedrock course treats requesting all four together as the key insight of grader design. Its observation, stated about models in general, is that without this context they tend to default to middling scores around 6.